Half a day is set aside to move a knitting-pattern converter to Claude Sonnet 5.6. Its developer opens the config and notices that the app's Amazon Bedrock traffic goes to the `bedrock-mantle` endpoint, while the published Bedrock ID, `global.anthropic.claude-sonnet-5-6`, is for `bedrock-runtime`.

Two checks settle what to do, in this order. First, look for Claude Sonnet 5.6 among the supported models of `bedrock-mantle`. If the list doesn't include it, the app should call `bedrock-runtime`, the endpoint for the `InvokeModel` and `Converse` APIs, instead.

Second, before changing endpoints, list the features that the converter depends on and check support for each one. Token counting is an example of a feature to verify. The developer also notes that the `global` prefix in the `bedrock-runtime` ID lets AWS route requests worldwide.